**Freshness × authority × agreement**

Confidence in a set of enterprise search results is assessed as freshness × authority × agreement: how recent the results are, how authoritative their origin is, and whether they concur. After that assessment, Claude writes a narrative answer that attributes its claims, then picks a level of detail suited to how many results there were. These are steps 4 (Assess confidence), 5 (Synthesize) and 6 (Format) in the workflow of knowledge-synthesis, a skill in Anthropic's enterprise-search plugin from the knowledge-work-plugins GitHub repository.